The owner of an internal ticketing API is told that Claude Tag agents will soon reach it through a gateway. She asks whether her API must learn to understand Anthropic's tokens, or whether it can keep using the credential it already accepts.

If the gateway follows anthropics/claude-tag-wif-gateway-sample, her API keeps its own credential. The gateway proxies requests at `/services/{name}/...` to mapped downstream services and injects a downstream credential taken from an environment variable. The Claude Tag token itself is never forwarded downstream, so her API does not receive it.

The gateway's operator supplies the credential when starting the service. The sample's Docker command does it with `-e`:

```bash
docker run -p 8000:8000 \
  -v "$PWD/config.yaml:/app/config.yaml:ro" \
  -e EXAMPLE_API_TOKEN=... \
  claude-tag-gateway-sample
```